Before sharing log output from an application that uses the Anthropic Python SDK, check which level produced it. Debug-level logs contain request bodies, prompts included, and can contain credentials, so keep them private. Info-level logs record a line per request. The level comes from the `ANTHROPIC_LOG` environment variable, set to `debug` or `info`, and the output passes through the standard library `logging` module.

```bash
# A line for each request
export ANTHROPIC_LOG=info

# Request bodies as well
export ANTHROPIC_LOG=debug
```